A physicist pulled projects from his old login into a newer one, then noticed that what the assistant had remembered about him was missing, along with his list of permitted sites. This is expected. When work from the standalone Claude Science app is added to Claude from another account or organization, three things don't come with it: memories about the user, websites the user allowed, and skills the user published.

To add his memories, he signs in to the account and organization he used them with and goes to claude.ai/move-claude-science. On Pro, Max, or Ultra, signing in that way also lets him add the websites he allowed. If the organization has HIPAA compliance enabled, memories don't come over at all.